**I started a new chat with Claude in Chrome to organize Google Drive and it went ahead without asking me. How do I make it check with me more?**

New chats in Claude in Chrome often open in Auto mode, a setting in which Claude may act without asking. For tighter control, switch the mode to "Manual", which some menus label "Manually approve". When an approval request comes up, choose "Allow once" and avoid allowing the whole site. Keep one limit in mind: even with these choices, a single approval can still cover several steps, so it does not amount to a confirmation for every individual action Claude takes in Drive.